At least 5 seconds is how long a Zoom recording should run when the goal is to capture a very short session. Anything under 3-5 seconds is not saved, whether it is a cloud recording or a local recording made through the SDK. This guidance comes from the "Known Limitations & Quirks" reference of the partner-built Zoom plugin for Claude, published in Anthropic's knowledge-work-plugins GitHub repository.